**Q: My eval runner is Python, so I went looking for a Python script in the claude-api skill that makes the report. Where is it?**

The report builders are Node scripts. The skill has two, under `shared/evals/report` in its base directory (the "Base directory for this skill" shown when the skill loads). `build-report.mjs` produces the full viewer. `build-report-lite.mjs` produces the lite report and is the fallback when the full builder isn't on disk. Both take the flow directory, the folder that holds your eval's results, as their argument:

```bash
R="<base directory>/shared/evals/report"
B="$R/build-report.mjs"; [ -f "$B" ] || B="$R/build-report-lite.mjs"
node "$B" .claude/hillclimb/<flow>/
```

The second line picks the full builder when that file exists and the lite one otherwise. The result is `.claude/hillclimb/<flow>/report.html`.